When one address exists both as a server in your Claude Code configuration and as a claude.ai connector (a remote MCP server on your account), interactive sessions stay with the configured server. The connector takes over only after you turn the configured server off or remove it. Claude Code points out the overlap during `claude mcp add --web` by printing `MCP server has the same address`, and the command carries on rather than stopping.